Approval has come through for a chocolate maker's recipe-scaling assistant, and the Organization Admin now has to find where to agree to the program's terms.

For Enterprise Frontier Safeguards (EFS), a beta on Claude Platform, the first place to look is the Programs page of the Claude Console at https://platform.claude.com/settings/programs. The **Enterprise Frontier Safeguards** card there carries an **Accept terms** button. When the button is absent, the admin signs in to the Verification Portal at https://portal.anthropic.com, selects the organization, and clicks **Accept terms** in the portal.

The click reaches further than the one assistant. It turns on the Compliance API, which records activity, for this organization and for any other eligible organization linked to the company's Verification Portal profile. If the chocolate maker has linked a second eligible organization for packaging copy, that one gets the Compliance API as well.